**Finding which plugin is filling the disk**

A researcher's laptop is low on space, and she has been hunting through folders to see how much data her Claude Code plugins have saved. The `--data-size` flag of `claude plugin list` measures each installed plugin's saved data directory. It works only together with `--json`:

```bash
claude plugin list --json --data-size
claude plugin list --json --data-size formatter@my-marketplace
```

The second command measures one plugin, named as `name@marketplace`. Results cover marketplace installs only. Each measured plugin gets a `dataDirSize` object with `bytes` and `human`; the field is absent if the directory is missing or empty. If the directory exists but couldn't be measured, `dataDirUnreadable` is `true`.

A name with no install record produces no list at all: the command prints `--data-size names a plugin that is not installed` and exits `1`.